`environment_variable` credentials, stored in a Claude Managed Agents (beta) vault, let an agent call a non-MCP API or a CLI that requires a secret. A vault is the platform's credential store, and this type of credential is substituted at egress. The approach does not fit every setup, and self-hosted sandboxes are one example. In those cases, expose the call as a custom tool, which keeps the secret on your host.